Placing a call, starting a batch, purchasing a phone number and spending wallet balance are all things Claude cannot do through this integration with the Bolna voice AI platform. What remains possible is inspection and agent setup: looking at agent lists and configurations, reading call history with complete transcripts, viewing call batches, checking the account's info and wallet balance, and creating or updating agents. These limits and abilities belong to the bolna connector on the Claude marketplace.